**`session token rejected` status for a claude.ai connector in Claude Code**

In the `/mcp` panel of Claude Code, a claude.ai connector can show as `session token rejected`. Its detail view reads:

```text
claude.ai rejected the session token. Run /login, then reconnect.
```

The status means that a connector request failed because claude.ai rejected the token from your Claude Code login. That token is your login, which is separate from the connector's own authorization in claude.ai. Authorizing the connector again therefore doesn't clear the status. Sign in with `/login` and reconnect the connector afterward.